**A token counter that runs too high**

Tomás built a small dashboard for his research lab's literature-search agent, which runs on the Claude Agent SDK. He adds up the token counts from every assistant message, and the sum balloons on runs where the agent calls several tools at once.

The cause is duplication. When tools are used in parallel during a `query()` call, the Agent SDK emits multiple assistant messages that share one `id` and carry identical usage data. Summing them all counts the same tokens repeatedly.

Tomás needs to record the IDs he has already counted and skip repeats. The ID is `message.message.id` in TypeScript and `AssistantMessage.message_id` in Python. Inside a TypeScript message loop, with `seenIds` declared as a `Set<string>` and `totalInputTokens` as a number:

```typescript
if (message.type === "assistant" && !seenIds.has(message.message.id)) {
  seenIds.add(message.message.id);
  totalInputTokens += message.message.usage.input_tokens;
}
```

Deduplicated values are accurate for input and cache tokens. Output tokens must come from the result message.